Slides that explain a product's strategy, lay out its roadmap or report on release readiness are the target of one skill in a Claude marketplace plugin. The listing for Presentations & Slides Design - Automations.app says the skill's slides show dependencies and milestones, together with tradeoffs and honest commitments. The identifier to look for is product-roadmap-deck.